A procurement analyst signed off on Claude's proposal to gather prices from three supplier websites. It worked through them unprompted, then stopped twice: once to open a fourth site, and once before downloading a price sheet. He wonders why his approval didn't cover those steps.

This is how "Manually approve" mode works in the classic side panel of Claude in Chrome, a paid-plan product. After he clicks "Approve plan," Claude acts independently within the plan's outlined parameters. It uses only the websites listed there, so he must manually approve any request for an additional site. Claude won't deviate from the plan without asking permission first. It also still checks before sensitive actions, such as downloading a file or entering sensitive information into a page. To avoid the stop for the fourth site next time, he can make sure the plan lists every supplier before approving it.